**The `tools` entry of "Research lead"**

The `tools` list of "Research lead", the coordinating agent in a Claude Managed Agents (beta) research example, holds one `agent_toolset_20260401` entry. Its `default_config` contains only a `permission_policy` of type `auto`; unlike the read-only worker's, it does not set `"enabled": False`. The `configs` list explicitly enables `web_fetch` and `web_search`, because the lead verifies sources itself. In Python:

```python
tools=[{"type": "agent_toolset_20260401",
        "default_config": {"permission_policy": {"type": "auto"}},
        "configs": [{"name": n, "enabled": True} for n in ("web_fetch", "web_search")]}]
```